An analyst at a small investment firm follows one American industry. In a single afternoon she may need a company's securities filing, a newly published federal rule, the status of a bill and a population figure. She asks whether one service holds all of these. Twinkle Hub, a government open data service in the Claude marketplace, lists seven kinds of United States material: the Federal Register, Congress (bills, votes and members), SEC filings, Federal Reserve data, Census data, federal spending and the US Code. Her company question maps to the SEC filings, her rule question to the Federal Register, her bill question to the Congress data and her population question to the Census data. All of it is reached through the same queryable interface.